**Q: I noticed earn-out dates in our integration tracker, so the corporate-legal skill must be monitoring whether the target hits its numbers. Right?**

That is a misreading of why the dates are there. The integration-management skill in Anthropic's corporate-legal plugin says it does not track earn-out performance. Earn-out milestones and payment dates do appear in its post-closing integration tracker, but only as reference dates, and the owner on those entries is set to finance. In the skill's words, "The business drives the numbers." The tracker can therefore show when an earn-out milestone or payment date falls and that finance owns it, while performance against the earn-out is not something the skill follows.